**Questions about following up on signatures with the Lumin plugin for Claude**

*What can Claude do once a document is out for signature?*
With the Lumin plugin from the Claude marketplace connected, Claude can check who has and hasn't signed a signature request, which is a request asking people to sign a document. It can also remind the signers.

*What does the user get when signing is finished?*
Claude can download the signed copies, and they come with their Certificate of Completion.

*Which tools deal with signature requests?*
Six tools do. Two are named for sending: `send_signature_request_on_lumin` and `lumin_send_signature_request_from_template`. The other four are `get_signature_request_on_lumin_by_id`, `remind_signature_request_signers`, `cancel_signature_request_on_lumin_by_id` and `lumin_get_signature_request_file`.

*How large is the whole tool set?*
The plugin lists 16 tools in total. Besides the six above, they include `get_lumin_user_information` and `get_workspace_info` for the account and workspace, and `upload_file_to_lumin`, `lumin_markdown2pdf` and `search_lumin_documents` for files and documents.

*What does the listing say the plugin is good for?*
According to Lumin's marketplace listing, two of its uses concern the period after sending: keeping track of agreements that are still waiting on signatures, and keeping signed records organized. The listing also says that the plugin helps with getting contracts signed faster and with reusing standard templates without starting from scratch.